For a scheduled calendar-cleanup job, a developer has linked her Claude Managed Agents deployment to its agent and environment with relative paths. She is about to write `../vaults/team.yaml` for the vault, the container that holds credentials, in the same style.

Vaults are the exception. In a deployment file synced by `ant apply` (Anthropic CLI, `ant` 2.18.0 or later), `vault_ids` takes `vlt_...` IDs, not paths. The order is to apply the vault first, then copy its ID from `claude-lock.json`, where each `resources` key is the file's path as the plan prints it:

```sh
ant apply vaults/team.yaml
jq -r '.resources["./vaults/team.yaml"].id' claude-lock.json
```

She puts the printed `vlt_...` value into the deployment's `vault_ids` and then applies the deployment file. The `agent` and `environment_id` references keep their paths, such as `../environments/cloud.yaml`.